**The Claude Code Review row and its starting limit**

The **Claude Code Review** row under **Services** on the **Organization settings > Usage** page can start without a spend limit. If the row shows a dash where the limit goes, a monthly limit is set automatically when a Claude Approvals policy's first billed review starts, and it can be changed once the amount shows. If Code Review was turned on before the policy, the row has no limit until someone sets one.